**Q: I figured good results were all about what I ask for. Is there more to it, and is it Claude-specific?**

What you ask for is only part of it. "Build good habits for working with AI", a part of the Claude Academy course AI Fluency for Scientists (beta), teaches that how you work with an AI affects the result as much as what you ask for. It gives you seven habits. They are not specific to Claude: they apply to any task and any AI tool. The habits get you better results while keeping you in control of your work, so the thinking and the decisions stay with you as the scientist.